After an update, a game studio's tools programmer opens his coding assistant and notices that it starts in a different permission setting than he remembers. He never configured one himself and wonders whether something broke.

Nothing broke. Claude Code 2.1.284 changed interactive terminal sessions and VS Code sessions to start in auto mode when no permission mode is configured. The change applies on every plan and every provider, so his studio's subscription or cloud choice makes no difference.

The condition matters: auto mode is the starting point only when nothing else has been set. The `permissions.defaultMode` setting still overrides it. If he wants sessions to begin in another mode, he sets `permissions.defaultMode`, and Claude Code starts in that mode rather than in auto mode.